For a primary efficacy endpoint measured as time until an event, such as survival or time to progression, protocols drafted with the clinical-trial-protocol skill from Anthropic's anthropics/healthcare repository present Kaplan-Meier curves, a log-rank test, median time-to-event, and a hazard ratio with its 95% CI and p-value. Schoenfeld residuals test whether hazards are proportional. The hazard ratio comes from the model `h(t) = h0(t) × exp(Treatment + [Covariates])`, which is a Cox regression.